**How do I find out when my stored claude.ai login in Claude Code runs out? I have scripts that depend on it.**

Claude Code 2.1.318 exposes that date in two places. Running `claude auth status` shows the date the stored claude.ai sign-in ends as `loginExpiresAt`. JSON results from `claude -p` carry it under a different name, `credential_expires_at`, so a script should read the field that matches the command it calls.

```bash
claude auth status
```

For `claude -p` with text output, 2.1.318 added a one-line warning on stderr. It starts appearing 10 days before the stored sign-in ends.